**Q: My Claude Security scan originally changed into a subfolder, and I'm now above it. Does continuing the scan change back in?**

Yes, with an exception. If the original scan ran a `cd` into its `scanRoot` and the working folder now lies above that root, the Claude Security plugin's continue-scan recipe has Claude run that `cd` again. It runs as a Bash call of its own, before the git commit check, and Claude runs the `cd` back before any later stop. The exception applies when a `.claude/workflows` or `.claude/output-styles` entry, or a `.claude` that is a link, now stands in that root or in a folder between. Claude then names it, says the command can go on here only once it is gone, and stops.